# Decision guide: push a Claude Code session to Desktop, or pull it in?

The Claude Code CLI and the Code tab of Claude Desktop run one engine and can be used simultaneously on the same machine and project. Stay in the CLI for scripting, automation, or a terminal workflow. Switch to Desktop when the task calls for visual review of changes, panes arranged side by side, or parallel sessions in a single window.

Two commands move an existing terminal conversation across.

**Push it with `/desktop` in the terminal** when the session is in front of you.

- On a Claude subscription, the session is saved and opened in the app, and Claude Code exits.
- On a Claude Console account or API key, you are asked what to open, for example a copy of the session or a new one.
- The command runs on macOS, Windows, and Linux outside WSL. ARM64 Windows needs Claude Code v2.1.334 or later. Linux needs v2.1.335 or later and a graphical desktop, and it excludes Docker, SSH, and background sessions.

**Pull it with `/resume` in the Desktop prompt box** when you need to find the session first.

- Close the session in the terminal beforehand.
- Desktop lists the sessions you started from the CLI on this computer. You can search them by title, folder, or branch and preview where each one stopped.
- The command exists in local sessions only. SSH, WSL, and cloud sessions don't offer it.

If you expect to return to the terminal later, `/resume` fits that plan. Desktop carries on with the same session, including its full conversation and context, instead of making a copy, so `claude --resume` still finds it afterwards.